`GET/POST/DELETE /rest/api/3/webhook` is the Jira Cloud REST API endpoint for dynamic webhooks, meaning webhooks registered by OAuth2 or Connect apps. The endpoint reference of the jira-api skill, part of the jira plugin in Anthropic's `anthropics/claude-tag-plugins` repository, attaches a restriction to it: callers who authenticate with a Basic-auth API token cannot use it. For that kind of credential, the reference directs you to the site admin UI to set up webhooks.

```
GET    /rest/api/3/webhook
POST   /rest/api/3/webhook
DELETE /rest/api/3/webhook
```